**First week with Claude Managed Agents. What does archiving a session actually do, and how do I call it from Python?**

Archiving prevents new events from being sent to the session and preserves its history. In the Python SDK for Claude Managed Agents (beta) the call is:

```python
client.beta.sessions.archive(session.id)
```

An archived session has the status `terminated`. The call isn't available while the session is `running`, meaning the agent is actively executing. In that case, send a `user.interrupt` event by itself, wait until the session is `idle`, and archive it then. If a workflow run is open, the archive might return a 400 error even on an `idle` session, or it might succeed and end the run.